Prior approval determines how much work lies ahead for a company whose software vendor asked it to seek zero data retention or Enterprise Frontier Safeguards (beta) for Claude. If Anthropic approved the company earlier, only linking the organization and finishing setup remain. Otherwise the company, which has to be an established organization verifiable from public records, submits the form and allows for a review by Anthropic that can run several weeks. This form is the Verification Portal application opened from the vendor's link.